`delete` on `client.files` takes one file out of Claude Files API storage. In TypeScript the call is awaited and receives the file's ID:

```typescript
import Anthropic from "@anthropic-ai/sdk";

const client = new Anthropic();

await client.files.delete("file_011CNha8iCJcU1wXNR6q4V8w");
```

Without this call, a file persists, unless it was uploaded with the optional expiry (`expires_in_seconds`) and that time arrives. Expiry isn't a guaranteed-deletion control. Deleting is free, needs no beta header, and requires SDK 0.119.0 or later. The Files API is not available on Amazon Bedrock or Google Vertex AI.